A front-end developer works in Claude Code's fullscreen mode and finds that a flick of the mouse wheel sends the conversation flying past the line he wanted. He also uses Claude Code in VS Code and wonders what has been consuming his usage this week.

Version 2.1.174 of Claude Code, Anthropic's agentic coding tool, addressed both. It added the `wheelScrollAccelerationEnabled` setting, which lets him disable mouse-wheel scroll acceleration in fullscreen mode. For VS Code, the same release added usage attribution to the Account & usage dialog, opened with `/usage`. The dialog shows cache misses, long context and subagents, and it breaks usage down per skill, agent, plugin and MCP. He can view these figures over the last 24h or the last 7d, and the 7d view answers his question about the week.